**Q: I'm converting a shell-script hook in my Claude Code plugin to a prompt-based one. Is there a standard list of steps I should follow?**

Yes. The hook-development skill in the plugin-dev toolkit (in the anthropics/claude-plugins-official repository) has a migration guide with a seven-step checklist for moving from a command hook, which runs a script, to a prompt-based hook, where an LLM evaluates natural language criteria:

1. Identify the validation logic in the command hook.
2. Convert hard-coded patterns to natural language criteria.
3. Test with edge cases the old hook missed.
4. Verify that the LLM understands the intent.
5. Set an appropriate timeout, usually 15-30 seconds for prompt hooks.
6. Document the new hook in the README.
7. Remove or archive the old script files.